**As an engineer who likes trying features early, what do I get from Claude Platform on AWS that would justify leaving Amazon Bedrock?**

Three gains fit that goal. First, new models and features typically arrive on the same day as on the Claude API, while Bedrock follows the Amazon Bedrock release schedule. Second, more Claude API beta features are open to you, switched on through the `anthropic-beta` request header. Third, you get code execution in Anthropic's managed sandbox.

Treat the first two as strong tendencies with limits. Same-day access is typical, and both it and beta access are subject to the feature limitations of Claude Platform on AWS. Check those limitations for any specific feature before you plan a migration around it.